A turn-scoped system message is a kind of mid-conversation system message on Claude Platform, meaning a system instruction added partway through a conversation. It applies only until the next user message. After that point it stays in the conversation history, but it renders nothing and costs no input tokens.